How many connection strings does one server need? A developer moving a construction-site reporting agent onto PostgreSQL sees several URL settings and also wants the server's housekeeping traffic routed separately from its main traffic.

On a self-hosted Claude Managed Agents server with `store.backend: postgres`, the one required string is `store.database_url` (`CMA_STORE__DATABASE_URL`). It is the PostgreSQL connection string and has no default, so it must be supplied.

The housekeeping route is optional. `store.control_database_url` (`CMA_STORE__CONTROL_DATABASE_URL`) is the connection string for the server's own upkeep connections, such as its heartbeat. Left unset, it takes the value of `store.database_url`. The developer sets it only to send those upkeep connections through a different string. Neither setting applies with the default `memory` backend.